**Q: Say there's already a workbook from an earlier run and I ask for a second model. Is Claude meant to add it as new tabs under xlsx-author, or start fresh?**

It is meant to start a separate file. The xlsx-author skill, in the earnings-reviewer plugin of Anthropic's financial-services repository, sets the rule "One model per file" and tells Claude not to append to an existing workbook unless explicitly asked. A second model therefore goes into its own workbook, written to `./out/<name>.xlsx` as the skill's output contract requires. The one exception is an explicit request, so if you want the new model added to the earlier workbook, say so directly. Without that request, the skill's instruction is not to append to it.